Anthropic's example for the message bus pattern, in which agents publish and subscribe to events, is a security operations automation system. In "Multi-agent coordination patterns," a triage agent classifies each alert by severity and type, sending high-severity network alerts to a network investigation agent and credential-related alerts to an identity analysis agent. A context-gathering agent fulfills enrichment requests that investigators publish, and a response coordination agent determines the action. The fit comes from three things: events flow from stage to stage, new agent types can be added as threat categories evolve, and agents can be developed and deployed independently.